A finance partner at a software company knows that the business has already committed to a level of spending with Anthropic. When the IT team asks for a new tool to automate employee requests, she wonders whether that commitment can help pay for it.

For Serval, it may. Serval is an AI-native service management platform powered by Claude, and it is available through Claude Marketplace. The listing says: "If you're eligible, you can put a portion of your Anthropic commitment toward your purchase." Two limits sit in that sentence. The option depends on eligibility, and it concerns a portion of the commitment. For the next step, the listing invites buyers to "Contact our team to find the right path for your organization," which is where the finance partner's question about her company's situation would go.